`org_security_control_attestation_updated` is an activity type in the Compliance API feed at `GET /v1/compliance/activities`. It concerns the organization's attestation for a security control. The activity is written when an administrator records, changes, renews or clears the attestation. It is also written when the attestation is ended automatically, so it does not always reflect an administrator's action.